**Questions from a team starting out with Claude Skills**

The answers below reflect Anthropic's advice as published on November 19, 2025 in "How to create Skills: Key steps, limitations, and examples." Skills are custom instructions, written in a SKILL.md file, that extend what Claude can do for a task or domain.

**How did a Claude.ai user get started?**
The steps given were to enable Skills in Settings → Features and to create a first project at claude.ai/projects.

**Could an organization manage Skills centrally in Claude.ai?**
Not at that date. Each user's Skills were individual to that user, and Anthropic said org-wide management and sharing capabilities were coming soon.

**What should the description of a first skill look like?**
It should center on capabilities and scenarios, because generic keywords are not what Anthropic recommends for triggering. Action verbs, specific file types and clear use cases all belong in it. Anthropic's illustration replaces "document processing skill" with "extract tables from PDFs and convert to CSV format for data analysis workflows."

**Which habits apply no matter how large the team is?**
Anthropic names five. Write down the business purpose of every skill. Make someone clearly responsible for maintaining and updating it. Prepare onboarding materials so that new team members learn how to implement shared skills. Track which skills deliver the most value. Follow consistent naming conventions.

**Why track value and standardize names?**
Knowing which skills are most valuable shows where maintenance effort should go first, and consistent names make skills easy to find.

**Is there help for larger deployments?**
Enterprise customers can explore additional deployment options and governance frameworks with Anthropic's customer success team.